The finance lead at a game studio wants separate spending budgets for the art and engineering teams. Priya, who administers the LLM gateway, searches Claude Desktop for a place to tag each user with a team and finds none.

The tag belongs at the identity provider. In gateway single sign-on, Claude Desktop forwards the provider's token to the gateway verbatim. It doesn't add, remove or rewrite any claims, which are the fields inside the token that describe the user. Priya therefore adds the extra claim, such as `groups` for team-level budgets, on her identity provider's authorization server.

If she needs to request a scope outside the default `openid profile email offline_access`, she sets `scopes` in the `inferenceGatewayOidc` configuration key. With the default `bearerTokenType: "id_token"`, an explicit `scopes` value must include `offline_access` to keep silent token refresh.